The Skill tool's "Unknown skill" error became more informative in Claude Code 2.1.269. When a bare skill name matches exactly one plugin skill, the error now gives that plugin skill's full name. The same release also changed artifact database reads: those that save into the session scratchpad no longer stop to ask for working-folder approval.